Finding and fixing vulnerabilities faster was the purpose for which the security team at JPMorganChase turned to Anthropic's frontier models. Anthropic said so on November 9, 2026, in its article on the firm's wider rollout of Claude Code. That article was not the first account of the effort: Anthropic's earliest description of it came in Project Glasswing.